Matching a SPIFFE ID is only part of connecting an Idira Secure Workload Access (SWA) workload to the Claude API. You also state the issuer, service account, workspace, scope and token lifetime. An example configuration uses a 600-second lifetime (`"token_lifetime_seconds": 600`), the scope `"oauth_scope": "workspace:developer"`, a `wrkspc_...` value in `workspace_id`, an `fdis_...` value in `issuer_id`, a `name`, and `"target": {"type": "service_account", "service_account_id": "svac_..."}`. All of these fields sit beside `match` in the federation rule.